A travel itinerary app alerts its on-call engineer to request a higher tier whenever the Claude Messages API returns a 429. Some alerts fire when usage is far below the organization's limits, and the handler can't tell the cases apart because every error has type `rate_limit_error`.

Some of these responses come from a ramp limit, which caps how fast token usage on a model can grow. A ramp limit 429 uses the same error type as an ordinary rate limit, so the type alone doesn't identify it. On the Messages API the distinguishing field is `error.details.error_code`, whose value is `ramp_limit_exceeded` for a ramp limit.

The handler should check that field in the error body. When it matches, the app should wait at least the seconds given in `retry-after`, then grow traffic more slowly.